# How to Handle SDK Versions When Releasing a Zoom Contact Center Integration

These steps follow the versioning and compatibility reference in the Contact Center skill of the partner-built Zoom plugin, a Claude plugin for Zoom integrations kept in Anthropic's knowledge-work-plugins GitHub repository. The first three steps are the reference's practical version policy, and the last two come from its platform notes.

**1. Report the SDK version at runtime.** Include the version of the Zoom SDK (software development kit) in the telemetry that the running application sends.

**2. Put upgrades on a schedule.** Maintain a planned upgrade cadence for the SDK.

**3. Validate the critical flows on every release.** The reference names four of them:

- launch/init
- engagement events
- channel open/close
- rejoin, which applies to mobile

**4. Check the iOS callback signature.** One iOS callback is singled out as a notable deprecation. If the app uses the deprecated form, move to the preferred form, which adds `description:` at the end.

Deprecated:

```
onService:error:detail:
```

Preferred:

```
onService:error:detail:description:
```

**5. Check which Smart Embed behavior the account has.** The reference identifies Smart Embed v3 as the forward path in the docs. An account may still have older embed behavior, however, and in that case the advice is to maintain version-gated integration code, meaning code that takes a different path depending on the embed version.